Before approving a new addition to his company's Claude setup, an IT administrator named Kwame wants an inventory: how many separate tools does the Dun & Bradstreet risk plugin bring, and how will he recognize them by name?

The D&B Risk Analytics plugin, listed by Dun & Bradstreet in the Claude marketplace, shows 24 tools. Their names follow one pattern, beginning with the prefix "RA" and ending with the suffix "Tool". Four examples are:

- RAPortfolioTool
- RASearchTool
- RAOverviewTool
- RAHistoryTool

Kwame can therefore record 24 entries in his inventory, each running from "RA" to "Tool". The list starts with RAPortfolioTool and ends with RAScreeningAlertsTool, and every name in between keeps the same shape.